The solo maintainer of a public Zoom app for meeting notes reopens code that he wrote years ago. When a user uninstalls the app, his server only marks the account inactive, and it checks incoming notices with an old credential. He asks what the server has to do instead.

The notice is Zoom's `app_deauthorized` event, a webhook that Zoom sends to the app's Deauthorization Notification Endpoint URL when a user removes the app. The zoom-oauth skill of the partner-built Zoom plugin in anthropics/knowledge-work-plugins states two requirements. The app must delete all associated user data after receiving the event, so marking the account inactive is not enough. The app must also verify the webhook signature using the secret token. The verification token was deprecated in October 2023, so if his old check relies on it, he needs to move that check to the secret token.